A security engineer at a game studio wrote a collector that finds Cowork conversations from staff laptops. It misses the ones that ran in the cloud, as well as those the team started with Claude in Slack.

The Compliance API, for Claude Enterprise organizations, splits sessions into two endpoint families, and the collector queries only one:

```text
/v1/compliance/apps/sessions/local
/v1/compliance/apps/sessions/remote
```

Local session endpoints return sessions that run on users' machines. Remote session endpoints return sessions that run in the cloud, in environments that Anthropic manages. The remote family also includes two more groups: Claude Tag sessions (started in Slack) that run on a self-hosted runner pool, and sessions in the new projects experience, wherever those run. Coverage of Claude Tag and the new projects experience is in beta.

Querying both paths brings in both kinds of session.